Smaller pages sound like the natural cure for a transcript page that is too large, but in the Claude Compliance API lowering `limit` cannot be relied on for this. Repeating the request is ruled out as well, whichever direction it was reading. If a newest-first (`order=desc`) read of a local session, one on a user's machine, failed at `GET /v1/compliance/apps/sessions/local/{session_id}/messages`, change that session to an oldest-first read. The 400 `invalid_request_error` in question is the one whose `error.details.error_code` is `transcript_page_read_limit_exceeded`.